**Running a script after every file edit**

To have Claude Code execute a check script each time it edits or writes a file, save the script, mark it executable using `chmod +x`, and add a command hook to `.claude/settings.json`. Passing `"args": []` skips the shell, so the script is launched directly. Files rewritten by a shell command fall outside this matcher. The event name to use is `PostToolUse`:

```json
{"hooks": {"PostToolUse": [{"matcher": "Edit|Write", "hooks": [{"type": "command", "command": "${CLAUDE_PROJECT_DIR}/.claude/hooks/api-policy.sh", "args": []}]}]}}
```